"Apply from a vendor's link" is the Anthropic guide that a Claude Platform vendor sends to a customer (an end customer) ahead of an enrollment link for zero data retention (ZDR). It lets the end customer gather what the application asks for. Once the end customer is ready, the vendor creates the enrollment link for that customer's user profile. Links are reserved for end customers who need ZDR, meet the application's conditions and are likely to qualify.